**`external_storage.failed` is not a daily reminder**

`external_storage.failed`, a Claude API organization webhook event (beta), reports that a customer-owned storage bucket failed Anthropic's daily check. If the bucket goes on failing, the checks on following days don't send the event again. Sequences can still look irregular, since either storage event can be missed: `external_storage.failed` might arrive twice in a row, and `external_storage.recovered` might arrive without an earlier failure event.